**Dialogue: two developers add thinking to a working Claude API tool loop**

**Ines:** The loop already works. Claude requests a tool, we run it, we send the next request. Why would adding thinking need more than a configuration change?

**Tomas:** Because thinking with tool use has its own rules on the Claude API. Start with what we return. In a loop that uses thinking, there are particular thinking-related blocks to send back, and our code currently keeps only what it needs for the tool call.

**Ines:** So I look for thinking blocks.

**Tomas:** And redacted thinking blocks. A response can contain those alongside ordinary ones. For these blocks, Anthropic documents the summaries, the signatures, how they stream and how to send them back. We stream and we send history back, so at least two of those affect us directly.

**Ines:** Can I run it a few times and see where the thinking shows up?

**Tomas:** Use that as a check, but where thinking appears in a tool loop is documented. I'd build from the rules and test against real responses afterward.

**Ines:** What else in our code is exposed?

**Tomas:** Two things. We set tool choice on some requests, and tool choice has rules once thinking is involved. We also adjust requests partway through a turn, and changes during a turn are covered by rules as well.

**Ines:** Then the work is four reviews: blocks to return, where thinking appears, tool choice, and mid-turn changes.

**Tomas:** Plus handling both kinds of block in the parser.